**Q: I'm new to Claude Code plugins. I assumed a prompt hook still points at a script file, just one that contains the prompt. Is that how it's set up?**

No, a prompt hook needs no script file, because the prompt text sits directly in the configuration. In the plugin-dev toolkit's hook migration guide, both types are placed under an event such as `"PreToolUse"`, with a `"matcher"` such as `"Bash"` and a `"hooks"` array. A basic command hook looks like this:

```json
{
  "PreToolUse": [
    {
      "matcher": "Bash",
      "hooks": [
        {
          "type": "command",
          "command": "bash validate-bash.sh"
        }
      ]
    }
  ]
}
```

A prompt hook swaps the array entry for one of this shape, with your instructions in place of the dots:

```json
{"type": "prompt", "prompt": "...", "timeout": 15}
```

Only the command version depends on a file like `validate-bash.sh`.